Tool calls that run immediately on arrival, with no wait for approval, are what a self-hosted Claude Managed Agents server gets from a worker built on an earlier SDK version. Such a worker runs every call it receives. To have the worker pause for approval where a call needs it, and skip any call denied by a policy, build the SDK worker on the latest version of the SDK.